# Shell variables and terminals in the self-hosted Claude Managed Agents Compose stack

Self-hosted Claude Managed Agents can run on one machine as a Docker Compose stack, which is intended for development and not for production. Two command-line tools operate it: `docker compose` runs the containers, and the `ant` CLI talks to the server's API. They need different environment variables, so each tool gets a terminal of its own.

**The `ant` terminal.** From the release's `compose` directory, two exports aim the CLI at the local server:

```bash
export ANTHROPIC_BASE_URL=http://127.0.0.1:8400
export ANTHROPIC_API_KEY=$(grep '^CMA_SERVER__API_KEY=' .env | cut -d= -f2)
```

The second name can mislead. In this terminal, `ANTHROPIC_API_KEY` carries the server API key, stored in `.env` as `CMA_SERVER__API_KEY`, which is the key that applications send to your server. It is not the Claude API key that the server uses for model calls.

**The Compose terminal.** Those two exports must stay out of it. When `docker compose up` runs in a shell that has them, Compose hands both values to the server, and the server then calls itself where it should call the Claude API.

The Compose terminal has one optional variable. The server's console requires single sign-on, and the release ships a mock sign-in provider for trying it out. With port 8080 free, this restart adds the provider:

```bash
export COMPOSE_FILE=docker-compose.yml:docker-compose.oidc.yml
docker compose up --build -d
```

The mock provider issues an administrator's token to anyone who reaches it, so use it with throwaway data only. That covers the sandbox containers on Docker Desktop, and machines on your network under some Docker Engine releases before 28.3.3. The `COMPOSE_FILE` export applies only to the terminal that ran it, and each new terminal opened for `docker compose` needs the line again.